A solar-installation planner copied from a colleague's setup finishes suspiciously fast: one turn, at most two helper jobs, a thin result. The code looks untouched.

If it is based on Anthropic's Python orchestration mode example for the Claude API (a session-level switch for subagent fan-out), check the environment for `DOC_TEST_MODE`:

```python
DOC_TEST_MODE = bool(os.environ.get("DOC_TEST_MODE"))
MAX_TOTAL_SUBTASKS = 2 if DOC_TEST_MODE else 200
MAX_SUBAGENT_TURNS = 1 if DOC_TEST_MODE else 15
MAX_MAIN_TURNS = 1 if DOC_TEST_MODE else 30
```

Setting that variable cuts both loops to a single turn and the subtask cap per Workflow call to 2. It exists so an automated docs harness can confirm the file compiles and completes quickly without the full orchestration. Leave it unset for real runs. The main loop then gets 30 turns and subagents get 15.